A small dental-scheduling company has an endpoint that explains why an appointment change was refused. Claude writes the explanation, and a hand-written function then uses regular expressions to cut the text apart and rebuild it as the JSON body that the front end expects. That function has become the most patched file in the repository.

Structured outputs on Claude Platform replace it. The developer describes the body as a JSON schema and sends the schema with the request, and Claude's response follows it. The feature is meant for cases like this one, where Claude's answer needs the format of an API response. In the Python SDK, the schema can be a Pydantic model passed to `client.messages.parse` as `output_format`, and the result is read from `response.parsed_output`. Structured outputs have stable status on the Claude API, and `claude-opus-5-6` is one of the supported models.